In the claude-for-legal repository from Anthropic, the `/claim-chart` skill gives each cell of a civil element chart a state: `supported`, `partial`, `disputed`, `gap` or `needs-discovery`. When the case is in the discovery phase, the skill focuses on elements marked `gap` or `needs-discovery` and asks what discovery each one needs. The answer is meant to name which witnesses, which document custodians, which interrogatories and which requests for admission (RFAs) are required.